**Q: I've used the Claude platform's Skills API for a while, mostly at the skill level. Am I right that there's a separate call for deleting one specific version of a skill, and a matching one for retrieving it?**

Correct on both counts. The Skills API addresses an individual version with a path that holds both the skill's ID and the version:

```
GET    /v1/skills/{skill_id}/versions/{version}    Get Skill Version
DELETE /v1/skills/{skill_id}/versions/{version}    Delete Skill Version
```

Get Skill Version uses **GET**, and Delete Skill Version uses **DELETE**. Both need two path values, `{skill_id}` and `{version}`. These endpoints are distinct from Delete Skill, which is a **DELETE** on the shorter path `/v1/skills/{skill_id}`.